`session.status_idled` is a webhook in Claude Managed Agents (beta). It fires each time a session goes idle, whatever the reason; waiting for approval is one example. The matching entry in the session's own events has a slightly different name, without the final "d":

```
webhook: session.status_idled
event:   session.status_idle
```

Use the webhook name when subscribing and the event name when filtering a session's events.